Someone who can edit a hostname's DNS records decides where that name leads. In self-hosted Claude Managed Agents, if such a name is marked as private for a Model Context Protocol (MCP) server, that person can steer your server toward different private addresses inside your network. For this reason, confirm that the DNS records are under your own control before adding a name to `mcp.private_hostnames` in the settings file.